An operations director at an advertising agency has heard about an AI spreadsheet assistant from a friend who uses it at home. He wonders whether it is only a tool for individuals or whether businesses like his rely on it too.

Anthropic's case study of Shortcut, the AI-powered spreadsheet tool from Fundamental Research Labs, addresses that question with adoption figures. According to the case study, Shortcut scaled from a consumer app to supporting more than 1,000 companies, with more than 100,000 users. Those users span consumers, ad agencies, hedge funds, and management consulting firms. The director's friend belongs to the audience Shortcut started with, and ad agencies such as his own are one of the business categories the case study names among its users.